**From a Go tool runner to printed text**

Printing Claude's answer from a Go service involves two steps after tools are registered with the beta tool runner: let the loop finish while handling a possible error, then pull text out of the final message's blocks. The first step is `runner.RunToCompletion(ctx)`; the second asserts each block to `anthropic.BetaTextBlock`. Here `getWeather` is an `anthropic.BetaTool` defined earlier.

```go
client := anthropic.NewClient()
runner := client.Beta.Messages.NewToolRunner(
	[]anthropic.BetaTool{getWeather},
	anthropic.BetaToolRunnerParams{
		BetaMessageNewParams: anthropic.BetaMessageNewParams{
			Model:     anthropic.ModelClaudeOpus5_6,
			MaxTokens: 1024,
			Messages: []anthropic.BetaMessageParam{
				anthropic.NewBetaUserMessage(anthropic.NewBetaTextBlock("Is it sunny in Lisbon?")),
			},
		},
	},
)
finalMessage, err := runner.RunToCompletion(context.Background())
if err != nil {
	log.Fatal(err)
}
for _, block := range finalMessage.Content {
	if textBlock, ok := block.AsAny().(anthropic.BetaTextBlock); ok {
		fmt.Println(textBlock.Text)
	}
}
```